**Reusing the same files and instructions across Claude chats**

When many chats need the same template, mapping, or rules, Claude can pick them up from one shared location, called a project. Any chat begun inside it draws on its files and instructions. You set one up from Projects by clicking New project, giving it a name, and finishing with Create project. One setting affects teamwork: some people see a Project coordinator switch at this step, and it has to be off for the project to be shareable with colleagues (sharing itself is for Team and Enterprise plans).